Anthropic's eval-audit-and-sweep skill requires Claude always to state the noise floor next to a sweep's headline result. The noise floor here is the size of pass-rate difference below which a comparison is usually not meaningful. The skill's example uses n=20 tasks: a single task is then worth 5 percentage points, so differences between configurations smaller than that usually carry no meaning.